"Will my editor and type checker understand this library, or will I be writing signatures for it myself?" asks a developer whose Ruby payroll-reporting tool is heavily typed. She also wants to know which networking library will carry the traffic once the tool starts calling the Claude API.

The Anthropic Ruby SDK, for Ruby 3.2.0 and later, answers both questions. It ships with comprehensive types and docstrings in three formats: YARD, RBS, and RBI. She has no need to author her own type definitions for the client.

For networking, the SDK's HTTP transport is `net/http`, which belongs to Ruby's standard library. Connections are pooled, and the `connection_pool` gem does that pooling. Her dependency notes can therefore record `net/http` as the transport, `connection_pool` for pooling, and YARD, RBS, and RBI for documentation and types.